# Pre-release checklist: a Python MCP server with skills for Claude

Use this list before releasing a Python MCP server that gives Claude skills through the MCP Skills extension.

**Methods**

- The extension's methods are added with the `Extension` class, because the MCP Python SDK (`mcp` 2.3.0) has no skills helper.
- `skills/list` puts one entry per skill in `skills`.
- `skills/get` looks up `params.uri` and returns the current entry in `skill`. Each load from a connector needs this call.
- `resources/read` returns a single `contents` item with the requested `uri` plus `text` or `blob`.
- Each of the three results includes the members below. `ttlMs` is an integer (the number here is an example), and `cacheScope` is `"public"` or `"private"`.

```json
{ "resultType": "complete", "ttlMs": 60000, "cacheScope": "public" }
```

**`SKILL.md` files**

- Frontmatter text that YAML can retype is in quotes, for example `"0755"`, `"yes"` or `"12:30"`.
- No YAML anchors appear, and no value contains `---`.
- Every `&` is followed by a space, except inside a word such as `R&D`.
- References to the skill's other files are plain relative paths, such as `templates/form.md`.

**Tools**

- Any tool that does the same job as a skill is still in `tools/list`. Claude chats and Claude Code setups that can't load skills can still get the tool list.
- Calls to that tool are accepted even when the request declares the Skills extension.